Greta's maintenance tooling takes servers out of rotation on a schedule. She wants those planned removals reported differently from an ordinary stop signal when her Claude Code runners exit.

The Claude Code self-hosted runner (public beta, Team and Enterprise plans) supports this in v2.1.271 or later through `--drain-marker-file <path>`, or `SELF_HOSTED_RUNNER_DRAIN_MARKER_FILE`, which is unset by default:

```bash
claude self-hosted-runner --environment-secret-file /etc/runner/secret --drain-marker-file /run/host/draining
```

Her tooling writes that file before it sends `SIGTERM`. If the file exists as the drain starts, the runner reports its exit to Anthropic as a host drain rather than a plain shutdown signal. Only the report changes. The drain runs as it would without the flag, including the `--drain-wait-sec` hold for in-flight work. Greta should choose a path on a local filesystem that sessions can't write to.